A materials chemist named Tomás pays for a Max plan and wants Claude to help analyze lab measurements. On the train, he searches his phone for a way to switch on research tools and finds nothing to install.

The feature he wants is Claude Science, a set of plugins and interactive viewers for analyzing data, searching the literature, and exploring results in a Claude chat. On Pro, Max, and Ultra plans, a user adds these plugins at claude.ai/science, and the step is done on a computer.

Tomás waits until he is at his laptop, opens claude.ai/science, and adds the plugins there. Months later, when he wants another plugin or needs to manage the ones he has, the route is the same: claude.ai/science, on a computer.